# Worked example: removing an external key config on Google Cloud (Anthropic managed)

An administrator reaches Claude through Google Cloud (Anthropic managed) and wants to remove an external key config that no workspace references any longer. The tool for the job is Delete External Key, a beta organization endpoint of the Claude API.

She begins with the ID of the External Key, which fills the endpoint's single path parameter, `external_key_id`. The parameter is a string limited to a length of 2048, and her ID is far shorter:

```bash
EXTERNAL_KEY_ID=ekey_01AbCdEfGhIjKlMnOpQrStUv
```

Her project is already stored in `ANTHROPIC_GOOGLE_CLOUD_PROJECT`. For authentication, the command asks gcloud for an application-default access token and sends it as the bearer token:

```bash
curl https://claude.googleapis.com/v1/projects/$ANTHROPIC_GOOGLE_CLOUD_PROJECT/locations/global/claudeOrganization/invoke/v1/organizations/external_keys/$EXTERNAL_KEY_ID \
    -X DELETE \
    -H 'anthropic-version: 2026-10-21' \
    -H "Authorization: Bearer $(gcloud auth application-default print-access-token)"
```

The URL places the project, the `global` location and `claudeOrganization/invoke` ahead of the usual `/v1/organizations/external_keys/` path. The reply has status 200:

```json
{
  "id": "ekey_01AbCdEfGhIjKlMnOpQrStUv",
  "external_key_id": "ekey_01AbCdEfGhIjKlMnOpQrStUv",
  "type": "external_key_deleted"
}
```

Two fields show the same ID. She records `external_key_id` in her notes, since `id` is deprecated in its favor and never differs from it.

Had the call failed, she would have looked in the body at `error.details.error_code`. HTTP status 400 accompanies the code `external_key_in_workspace_policy`, one of the two codes specific to this endpoint. The other is `sandbox_egress_restricted`, with status 403.